While writing Ruby code for a farmers' market vendor portal, a developer wants Claude Sonnet 4.6 to reason about stall assignments without returning the reasoning text. One teammate's snippet has a trailing underscore on the option name and another's doesn't, and she suspects a typo.

Both spellings are right, each in its own place. The Messages API field is `thinking.display`, which sets the text that thinking blocks hold. In Ruby, a plain hash takes `display:`, and the typed class spells it `display_`. The hash form looks like this:

```ruby
thinking = { type: "adaptive", display: "omitted" }
```

Code that builds the setting with the typed Ruby class uses `display_` instead. Sonnet 4.6 defaults to `"summarized"`, so `"omitted"` has to be set for the blocks to come back empty.